A nightly workload at a print-shop ordering platform logs 403 on Monday and 503 on Thursday. It calls the Claude API's two beta requests (`platform-efs-attestation-2026-11-05`) for Anthropic's eligibility list for zero data retention (ZDR): one finds the newest version, and the other downloads its CSV.

The two codes mean the same thing on either request. A 403 error says that the credential lacks the role these requests need, which is the developer role or higher, so the fix is a credential with that role. A workload uses a Workload Identity Federation token with the `workspace:developer` scope, and a developer on their own machine uses CLI sign-in.

A 503 error calls for a different response: try the request again.